Maintainers of a Model Context Protocol SDK take on no new duties when a Deprecated feature is finally removed from the MCP specification. Their lifecycle work comes earlier, once the feature becomes Deprecated, when Tier 1 SDKs surface the deprecation to their consumers. SEP-2596 (created 2026-04-17) ties that work to the SDK Tiering System defined in SEP-1730 and adds nothing for SDKs at the removal stage.